Picture an app with many end customers on Claude Platform, each with their own user profile. Anthropic can begin refusing inference requests sent with one profile's ID, either some of them or all of them, and leave the other customers' requests unaffected. That scope, one user profile and only while the measure is open, describes an enforcement action, which takes the form of either a restriction or a ban.